Instructions written for a whole workspace have no effect on Claude Tag's replies in a channel shared with another company through Slack Connect, while instructions on the channel itself are followed. The same cut applies to instructions on the **Slack** page and to connections and repositories inherited from either level. An environment chosen for the scope is skipped too, and the standard environment is used for the session. These limits are part of channel-only access, the cap on Claude's access in Slack Connect channels.